**Our Claude-powered app feels slow. Before I start tuning everything else, does the model I picked matter for response time?**

It matters a lot. Choosing the right Claude model for your use case's requirements is a key way to reduce latency, the delay before you get a response. Claude models differ in their capabilities and performance characteristics, so the choice affects both how fast your app responds and what it can handle.

The evaluation data in the Claude Cookbook's retrieval augmented generation guide, published July 2, 2024, described the goal as finding the best balance of speed and capability for the specific use case. Start by defining what your app needs the model to do, then select the Claude model that meets those needs with the best speed.